`deployment.paused` is a Claude Managed Agents webhook type for scheduled deployments. It fires when a deployment is paused by request. It also fires when the deployment is paused automatically because a scheduled run failed with a non-recoverable error: an archived subagent, or an archived or missing environment. Recoverable failures, including rate limits, do not auto-pause a deployment. The event alone can therefore mean either a deliberate pause or an automatic one.